"Unified Claude" and the "unified HIPAA configuration" have similar names but refer to different things. Unified Claude is a product experience that combines chat and Cowork in one. The unified HIPAA configuration is an organization setting on Claude Enterprise plans that lets a Business Associate Agreement with Anthropic cover several products together. An organization can have the configuration without turning on unified Claude.